**I've run engagement surveys for years, and the readouts get polite nods and then get filed away. Does anything in the Claude Cowork prompt address that?**

One clause does. The recommended engagement survey prompt for Claude Cowork asks for the top three themes, supporting quotes, and then:

```
a draft 30-day action plan for each
```

Requesting an action per theme changes what the one-page People brief is for. A list of themes is a finding that can be filed. With a draft 30-day plan attached to each theme, the readout becomes something a leader can commit to in the meeting itself. Keep the words "for each" so that all three themes come with a plan.